`ANTHROPIC_API_KEY` is read by three kinds of sample in the Claude docs: SDK samples, CLI samples, and cURL samples that send the `x-api-key` header. Setting the variable to a Developer API key lets them run with no other edit, apart from one case. When the key is scoped to the organization instead of a single workspace, every Claude API sample must also name a workspace, which is done with the `anthropic-workspace-id` header.